Reading a trace from a hardware store's chat assistant, a performance engineer notices that a tool started running before the model had finished its output for that round. She wonders whether the timestamps are wrong.

They can be correct. The `shopping_agent_runtime` package in Anthropic's commerce-agents repository, which runs the shopping agent's turn loop on the Messages API, dispatches tool calls eagerly. The behavior is named `eager_tool_dispatch`. A call executes the moment its content block closes in the stream, while the model is still writing the rest of the round.

The trigger is the end of that one content block, and the runtime does not wait for the whole round to finish. Tool calls run concurrently through `shopping_agent.executor`, so overlapping spans for model output and tool execution are what the engineer should expect to see.